A private github.com plugin source is a private repository that an entry in a marketplace's `marketplace.json` points to. On a Team or Enterprise plan, organization sync on claude.ai accepts it when it shares the marketplace repository's owner. One more condition applies if that owner is a personal GitHub account and you add the marketplace on or after December 10, 2026: the source must also be in the marketplace repository itself.